`disable-model-invocation` and `user-invocable` are the two frontmatter fields that control who can invoke a Claude Code skill, according to the claude-automation-recommender skill in the claude-code-setup plugin (anthropics/claude-plugins-official). Setting `disable-model-invocation: true` makes a skill user-only, intended for side effects such as deploy, commit and send. Setting `user-invocable: false` makes it Claude-only, intended for background knowledge. By default, with both omitted, both the user and Claude can invoke it. The report template shows the user-only form:

```yaml
---
name: [skill-name]
description: [what it does]
disable-model-invocation: true  # for user-only
---
```